**Q: My user messages are plain strings and my history is full of tool calls. How do I put a prompt cache breakpoint on the conversation?**

Write the final user message's content as a list of blocks, so that there is a block to carry `cache_control`, the field that sets an explicit breakpoint in the Claude Messages API. In Python:

```python
{
    "role": "user",
    "content": [
        {
            "type": "text",
            "text": "Yes, please tell me about the Perseverance rover specifically.",
            "cache_control": {"type": "ephemeral"},
        }
    ],
}
```

On each later request, move the marker to the new final message, and the conversation is cached incrementally as it progresses. Tool calls are no obstacle: the history before the breakpoint can contain `tool_use` blocks from the assistant and `tool_result` blocks from the user.